**Q: I just installed the claude-code-setup plugin and I'm brand new to all this. What kinds of requests is its recommender skill actually for?**

The description of claude-automation-recommender, the skill inside Anthropic's claude-code-setup plugin, names five situations. It is meant for when a user asks for automation recommendations, wants to optimize their Claude Code setup, mentions improving Claude Code workflows, asks how to first set up Claude Code for a project, or wants to know what Claude Code features they should use. A newcomer setting up a first project is therefore one of the intended cases. The plugin's README gives these example prompts:

```
"recommend automations for this project"
"help me set up Claude Code"
"what hooks should I use?"
```